For China or for custom hosting, a web app built on Zoom Meeting SDK Web Client View (the full-page Zoom meeting interface) can set the CDN path as one step of initialization. The step is optional. As shown in the Zoom plugin's skill, it takes two arguments, `'https://source.zoom.us/{VERSION}/lib'` and `'/av'`, which are passed to `ZoomMtg.setZoomJSLib()`.